"We had people begging for Claude accounts—literally," recalled Samantha Garrett, head of an internal AI Solutions team, describing a period when more employees wanted licenses than were available. Staff at her company had tools from multiple AI vendors, and Garrett called Claude "an extremely popular choice over the last six months." The company was Canva, the design and collaboration platform, and the remarks appear in an Anthropic customer story.